**Q: My understanding is that Managed Agents is meant to take over the plumbing I'd normally build myself for an agent. Is that right, and what plumbing does Anthropic mean?**

Yes, that matches Anthropic's own framing. In its description of a Code w/ Claude 2026 session, Anthropic says that building agents used to mean spending development cycles on four kinds of work. Developers had to set up secure infrastructure, manage state, handle permissioning, and rework their agent loops whenever a model was upgraded. According to Anthropic, Managed Agents, which is part of the Claude Platform, now handles that layer for developers. The session where this claim appears is titled "How to get to production faster with Claude Managed Agents."